**Tool errors inside the tool runner loop**

A tool whose code raises an error during a Messages tool runner loop in the Anthropic SDK is marked `ERROR` on its tool span, while the loop itself keeps going. Look at the tool spans in the OpenTelemetry trace to find such failures. The enclosing span, `anthropic.messages.tool_runner`, stays open until the loop finishes, and it closes with an unset status in the case where the application stops the runner.